A follow-up question to Claude Opus 5.5 on the Claude API carries the previous turn along as input: the prompt, the answer, and the reasoning that was already paid for once at the output rate. This repeat charge applies on models that keep earlier thinking blocks in the context. To have those earlier turns and their thinking billed at the model-specific cache read rate, use prompt caching.